**`setup_template_version`**

`setup_template_version` is a read-only String on each item of the `anthropic_beta_external_storages` data source in the Anthropic Terraform provider. It gives the version of Anthropic's setup template whose IAM role names the External Storage was found to use at activation. The attribute is null if no version was recorded, which is the case for storage that has not yet been activated or that is not on S3.